A developer looking for the async tools switch in Claude Managed Agents (beta) finds it among the parameters used to create a session, alongside the agent ID and environment ID. With the Anthropic Rust SDK, the parameters are built first, the switch is applied to them, and the result is handed to `client.beta().sessions().create(...)`. The switch itself is `.async_tools(BetaManagedAgentsSessionAsyncToolsParams::enabled())`:

```rust
let params = SessionCreateParams::builder().agent(&agent_id).environment_id(&environment_id).build();
let session = client
    .beta()
    .sessions()
    .create(params.async_tools(BetaManagedAgentsSessionAsyncToolsParams::enabled()))
    .await?;
```